At the monthly team gathering of a community health nonprofit, volunteer coordinator Hannah used to project the slides prepared for the board. The CPR instructors and workshop helpers glanced at the finance charts and lost interest.

Staff and volunteers respond to program performance and participant feedback, so those are what Claude should emphasize in visualizations meant for them. Financial health and risk indicators are the board's priorities.

Hannah's spreadsheet already holds completion rates and satisfaction scores for each program by quarter. She uploads it to Claude and writes: "These slides are for our staff and volunteers. Show how each program performed and what participants thought of it." Identifying the team as the primary audience before finalizing lets her keep the metrics that matter to the people who deliver the programs.